With no simulation yet run on a thinner-walled variant, a structures engineer works out its stiffness by cubing the wall thickness from the model. He isn't sure whether to call the result a calculation finding or his own opinion. The trade-study-report skill in the Claude for Manufacturing plugin puts it in a third category. An estimate, meaning a value computed from model values by a stated formula, is neither analysis nor opinion. Stiffness scaled as t³ from `wall_thickness` is the skill's own example. Claude is told to label such a score `estimate`, print the formula and its inputs beside it, and never let it be read as either analysis or judgment. His cell would therefore show the `estimate` label, the t³ scaling and the `wall_thickness` value used.